**We already have a spend commitment with Anthropic. Can Claude usage inside a third-party platform count against it?**

Yes, when the platform supports linked billing on the Claude Platform, which Anthropic introduced in beta on November 17, 2026. You link your Claude Platform organization to the third-party platform through a flow that Anthropic hosts. After linking, you can draw down from your existing Anthropic commitment for the Claude API usage billed to you. A commitment isn't required, because customers can also pay as they go. In either case Anthropic bills your organization directly, and you don't share an API key with the platform.